The IDE (Investigational Device Exemption) risk assessment in the clinical-trial-protocol skill from Anthropic's anthropics/healthcare repository weighs five factors. For four of them, a "yes" is a Significant Risk (SR) signal: the device is implanted (permanent, more than 30 days, or an invasive implant), it sustains or supports life, it is of substantial importance to diagnosis or treatment, or its failure could cause serious injury or death. The fifth factor is precedent, where Claude matches how similar devices were classified as SR or Non-Significant Risk (NSR).